Sellers and agents can reason over the full revenue cycle, automate pipeline updates, and take governed action without leaving Claude by using a plugin that carries 37 prebuilt sales skills. Its name is Salesforce in Claude. Claudeforce, the expanded Anthropic and Salesforce partnership of August 2026, launched with this plugin.